An occurrence does not have to be considered related to the study intervention in order to be an adverse event (AE). The wording behind this, attributed to 21 CFR 312.32(a), is "any untoward medical occurrence associated with the use of an intervention in humans, whether or not considered intervention-related." Protocol writers find it as the customizable example AE definition in Section 8.3.1 of the NIH/FDA clinical protocol template, included in the clinical-trial-protocol skill of Anthropic's anthropics/healthcare GitHub repository.